A research assistant at a local history project opens the JSON file that Deepgram wrote after transcribing a recording. It holds far more information than he wants, and he has been copying the spoken words out by hand before passing them to Claude. The Claude Cookbook notebook on Deepgram transcription and interview questions (published April 10, 2024) includes a short Python function for this. `get_transcript` opens the file, parses it with `json.load`, and returns only the plain transcript text from the first alternative of the first channel:

```python
import json

def get_transcript(transcription_file):
    with open(transcription_file) as file:
        data = json.load(file)
        result = data["results"]["channels"][0]["alternatives"][0]["transcript"]
        return result

message_text = get_transcript("transcript.json")
```

The returned string, `message_text`, is what the notebook then sends to Claude through the Anthropic Python SDK to get interview questions.